An analyst at a CRM company forecasts that everyone who adds its connector in Claude will be offered instant registration with their Claude account. Many of the company's prospects work at large firms, and many use Claude on their phones. The developer reviewing the forecast thinks it is too high.

He is right. In Sign in with Claude, a beta feature, connector sign-up starts from a dialog box that offers **Continue with Claude**, and some people never see that dialog box. Examples include members of Claude Enterprise organizations and people on the Claude mobile apps.

That limits how far connector sign-up reaches. The CRM forecast should leave those groups out of the count of people who can register through the dialog box.